A finance analyst has just asked Claude for a cost basis spreadsheet from TRES Finance, and he wonders why no link has appeared straight away.

The delay is deliberate. The tres-cost-basis skill in the TRES Finance plugin for Claude Code marks this as critical: while a report's status is `IN_PROGRESS`, the file has not been written to S3 yet, and the link will return a NoSuchKey error. The skill tells Claude to poll the `report` query about every 10 seconds:

```graphql
query Reports($limit: Int, $offset: Int) {
  report(limit: $limit, offset: $offset, ordering: "-created_at") {
    totalCount
    results {
      id
      name
      status
      downloadUrl
      createdAt
    }
  }
}
```

Only when `status` is `"DONE"` should Claude present the `downloadUrl` to him.